**When a remote MCP sign-in stops working mid-session in Claude Code**

A remote MCP server can refuse your credential on a tool call in the middle of a Claude Code session, and an expired sign-in or token is one cause. If it is a server you sign in to from Claude Code, including a claude.ai connector, open `/mcp`, pick that server, and repeat the sign-in from the server's menu. The message that marks this case is `MCP server "<name>" needs you to sign in again (run /mcp to re-authenticate)`.